Beatriz, a pastry cook from Brazil, keeps a note on her phone listing things that help when her thoughts turn dark. She wants something more structured, but she thinks most clearly in Portuguese and expects guided tools to be English only.

The digital safety plan among Claude's crisis resources suits this. Provided by the nonprofit Koko, it is a short personal plan covering warning signs, ways to cope, people to reach out to, and ways to make surroundings safer. It is currently available in English, German, Spanish, French, Italian, Portuguese, Russian, Japanese, and Chinese, and more languages are added regularly. Beatriz can make hers on Koko's website in about five minutes. The plan isn't a substitute for crisis support: in a crisis, she should contact a helpline through claude.findahelpline.com.